**Requirements shared by all third-party paths (Claude for M365)**

The four third-party connection paths of Claude for M365 (LLM gateway, Bedrock direct, Vertex AI direct, and Foundry direct) have common prerequisites. Each needs Claude for Excel, PowerPoint, Word, or Outlook installed from Microsoft AppSource or via admin deployment. Each also needs Microsoft 365 with Entra ID for admin consent and token issuance. The organization's IT team manages the resources behind the path, and Anthropic cannot provide or reset credentials.